Before a budget meeting, the head of marketing at a software training company has to defend last quarter's spending. Finance asks which campaigns actually brought in deals, and the HubSpot figures he has pulled give credit in ways he cannot explain.

The skill for this question is hubspot-campaign-attribution, one of the Agent Skills in the HubSpot Skills - Automations.app plugin on the Claude marketplace. Attribution means assigning credit for business results to particular campaigns, and this skill audits it in HubSpot. Its audit covers sourced and influenced reporting as well as the pipeline or revenue credited to campaigns, which are the numbers that finance is questioning.

He gets the skill by adding the plugin through the "Add to Claude" button on its marketplace listing, where hubspot-campaign-attribution is among the included skills.